A front-end team at a museum has been converting its website's components to TypeScript one file per day. Amara, who leads it, would like the rest converted simultaneously but fears that concurrent edits will trample each other.

The fit here is a dynamic workflow in Claude Code, a Claude-written script that runs many subagents together. A parallel migration proceeds in three steps. The workflow finds the files that need migrating, transforms each one inside an isolated copy so that edits can't conflict, and verifies every result. Amara requests it in plain language:

```text
use a workflow to migrate every component under src/components/ from JavaScript to TypeScript, working on each file in its own isolated copy
```

The phrase about an isolated copy answers her concern about collisions. Dynamic workflows work on all paid plans, with Anthropic API access, and on Amazon Bedrock, Google Cloud's Agent Platform and Microsoft Foundry; on Pro they are enabled in `/config`.